The URL `https://platform.claude.com/workspaces/default/agents/sessions/{session_id}` shows the trace of a Claude Managed Agents (beta) session. Its last segment is the session's ID. The `default` segment is right only when the API key is in the Default workspace; for a key in any other workspace, put that workspace's ID there. In Rust, the link can be printed right after the session is created.

```rust
let session = client.beta().sessions().create(params).await?;
println!("Trace: https://platform.claude.com/workspaces/default/agents/sessions/{}", session.id);
```